**The connection status for one of our user profiles says `not_connected`, but the customer swears they approved us. How can both be true, and can we still serve them?**

In Claude Platform's linked billing (beta), `not_connected` means that the customer hasn't linked their Claude organization through the app you are checking. They may well have approved a different app of yours, such as a separate test app, and that link doesn't carry over to this one.

Billing that profile through this app returns 403 `user_profile_billing_not_authorized` until the customer links through it. In the meantime a request can bill only you, with `bill_to: "self"` in `billing_policy`, sent as your operator service account. That fallback is unavailable if Anthropic has limited your organization to billing customers.